Code that parses Claude activity events should look for them in an array named `data`, not at the top level of the response body. The top level is a JSON object, and its other three fields are `has_more`, `first_id`, and `last_id`. Each element of `data` is an `Activity` record. This is the shape of a successful response from the Compliance API's Activity Feed, which is served at `GET /v1/compliance/activities`.